An organization with an existing Anthropic commitment can put that commitment toward a code security product from Rubrik. The product, Rubrik Code Guardian, is sold through the Claude Marketplace and uses Claude to review code for exploitable vulnerabilities. To settle the best way to buy it, the listing directs organizations to get in touch with the team.